Task-completion evals matter most when comparing agent architectures, according to Anthropic's article "Building agents: When to fold subagents into your main agent loop," and Anthropic advises working toward them over time. A good starting point for tracking answer quality is grading the agent's final message against a rubric. While an orchestrator is still in place, teams should also track routing accuracy, meaning whether the right subagent was picked. After a subagent has been folded into the main loop, that check is replaced by whether the agent loaded the right skill or called the right tool.